Knowing that one Claude client can serve many threads, the author of a subtitle-timing tool in Ruby goes further: she keeps a single request-parameters object in a global, and each worker thread edits it before sending.

The thread guarantee doesn't stretch that far. In the Anthropic Ruby SDK, `Anthropic::Client` instances are threadsafe, but unless otherwise specified, the SDK's other classes have no locks protecting their underlying data structure. A lock is what stops two threads from changing the same data at once.

She keeps the shared client and builds a separate object inside each thread:

```ruby
params = Anthropic::MessageCreateParams.new(
  max_tokens: 1024,
  messages: [Anthropic::MessageParam.new(role: "user", content: "Hello, Claude")],
  model: Anthropic::Model::CLAUDE_OPUS_5_6
)
anthropic.messages.create(**params)
```

Here `anthropic` is the shared `Anthropic::Client`.